# MCP review scheduling

Review scheduling determines the order in which Model Context Protocol (MCP) proposals, called SEPs, are heard. Formal reviews take place at regular Core Maintainer meetings during the review window. Release managers build each agenda from the SEP review queue in this order:

1. Proposals ready for formal review come before pre-reviews.
2. Within each group, roadmap-aligned proposals come first.
3. With equal roadmap alignment, the oldest readiness date comes first.

The reason for any exception is recorded in the queue by release managers.